**Q: We built a solid eval suite for our enterprise agent six months ago. What upkeep does it need so the scores still mean something?**

Anthropic's December 2026 article "Don't let infrastructure slow down your agent build" says evals need maintenance in order to give a high-quality signal, and it names two jobs. The first is triggered by change: when the business process changes, refresh both the test cases and the frozen copy, meaning the snapshot of business data that the eval examples are built from. The second is recurring: subject matter experts should check regularly that the graders, which score the agent's results after each trial, are still scoring in the correct way.